Three teams at an accounting-software company want the same thing: a cheaper Claude model doing the routine steps, with a stronger one on call for hard decisions. One team sends API requests directly, another runs sessions on Claude Managed Agents, and the third works in Claude Code.

All three are describing the advisor strategy, in which a smaller executor model runs the loop and consults a frontier model on demand. The way to switch it on depends on the surface:

* For direct requests, add the advisor tool to the request. It is a beta feature.
* On Claude Managed Agents, give the session an advisor.
* In Claude Code, the advisor tool is supported as well, as described at code.claude.com/docs/en/advisor.

Enabling it is only the start. An advisor can help only when the executor consults it, so each team should measure its consult rate.